**Which code has to change for an upgrade to Claude Opus 5.6?**

Switching an application over to Claude Opus 5.6 raises two separate questions: which parts of the code need editing, and which prompts need adjusting. On prompts, Anthropic advises keeping the ones already running on Claude Opus 5.5 and changing them only where a behavior described in its Claude Opus 5.6 prompting guide shows up. The question about code has a document of its own, the Claude Opus 5.6 migration guide, published at https://platform.claude.com/docs/en/models/opus-5-6/migration-guide.